**`client.beta.environments.work.list` and `client.beta.environments.work.stats`** are beta methods in the Anthropic TypeScript SDK that read work at the level of one environment. `list` calls GET /v1/environments/{environment_id}/work and returns `BetaSelfHostedWorksPageCursor`. `stats` calls GET /v1/environments/{environment_id}/work/stats and returns `BetaSelfHostedWorkQueueStats`. Each takes the environment ID as its positional argument, followed by a parameters object.

```ts
client.beta.environments.work.list(environmentID, { ...params })  // -> BetaSelfHostedWorksPageCursor
client.beta.environments.work.stats(environmentID, { ...params }) // -> BetaSelfHostedWorkQueueStats
```